Customer-managed encryption keys affect how the Compliance API messages endpoint for local sessions, `GET /v1/compliance/apps/sessions/local/{session_id}/messages`, fails. When the key is disabled, revoked, destroyed or unreachable, each page holding content it cannot decrypt returns a 503 with "Captured content is temporarily unavailable. Try again shortly." The error continues as long as the key cannot be used. Its wording matches the transient version exactly, and an unusable key is never reported as `not_captured`. The only clue pointing to the key is that the error keeps recurring for that organization.